**Worked example: archiving a Workspace on Claude Platform on AWS**

An administrator on Claude Platform on AWS wants to archive a Workspace. Authentication there uses AWS SigV4 signing with an access key pair, plus an `x-amz-security-token` header for the session token and an `anthropic-workspace-id` header.

```bash
curl https://aws-external-anthropic.$AWS_REGION.api.aws/v1/organizations/workspaces/$WORKSPACE_ID/archive \
    -X POST \
    -H 'anthropic-version: 2026-10-21' \
    --aws-sigv4 "aws:amz:$AWS_REGION:aws-external-anthropic" \
    --user "$AWS_ACCESS_KEY_ID:$AWS_SECRET_ACCESS_KEY" \
    -H "x-amz-security-token: $AWS_SESSION_TOKEN" \
    -H "anthropic-workspace-id: $ANTHROPIC_AWS_WORKSPACE_ID"
```

Two variables mention a workspace. `$WORKSPACE_ID` sits in the path and selects the Workspace to archive, while `$ANTHROPIC_AWS_WORKSPACE_ID` fills the header.

Archive Workspace returns a Workspace object. The endpoint's example response is:

```json
{
  "id": "wrkspc_01AbCdEfGhJkLmNpQrStUvWx",
  "archived_at": "2024-11-01T23:59:27.427722Z",
  "compartment_id": "f8a7b6c5-4d3e-4f1a-8b9c-0d1e2f3a4b5c",
  "created_at": "2024-10-30T23:58:27.427722Z",
  "data_residency": {
    "allowed_inference_geos": "unrestricted",
    "default_inference_geo": "global",
    "workspace_geo": "us"
  },
  "display_color": "#6C5BB9",
  "external_key_id": "ekey_01SDCCSbTxrXDpWc1phhtcfK",
  "name": "Workspace Name",
  "tags": {
    "env": "prod",
    "team": "platform"
  },
  "type": "workspace",
  "user_profile_id": "uprof_01SDCCSbTxrXDpWc1phhtcfK"
}
```

Prefixes tell three IDs apart: `wrkspc_` on `id`, `ekey_` on `external_key_id` and `uprof_` on `user_profile_id`. Two fields are nested objects. `data_residency` shows `allowed_inference_geos` as `"unrestricted"`, `default_inference_geo` as `"global"` and `workspace_geo` as `"us"`. `tags` maps keys to values, here `env` to `"prod"` and `team` to `"platform"`. The remaining fields are `archived_at`, `created_at`, `compartment_id`, `display_color`, `name` and `type`.